**Q: I came across something called "duende-skills" on claude.com. Is that a plugin for Claude Code?**

Yes. `duende-skills` is the marketplace identifier for Duende Agent Skills, a plugin listed in the Claude plugin marketplace on claude.com, at https://claude.com/marketplace/plugins/duende-skills. Its listing describes it as "Duende development skills and agents for Claude Code," so the package contains two kinds of components, skills and agents, both aimed at Duende development work. The stated subject matter is identity and security: OAuth/OIDC protocols, IdentityServer, token management, ASP.NET Core authentication and authorization, BFF patterns, and secure identity architecture. The marketplace page also includes a link to view the plugin's source.